Zero data retention (ZDR) eligibility extends to Claude's reasoning before an answer, with one caveat: Covered Models are subject to restrictions. Availability is stable across Microsoft Foundry, both the Google managed and Anthropic managed forms of Claude Models on Google Cloud, Claude Platform on AWS, Amazon Bedrock along with its bedrock-runtime variant, and the Claude API. The feature with this status and eligibility is thinking.